**Q: Our router picks among Claude Fable 5.2, Claude Mythos 5.2, Claude Opus 5 and Claude Opus 4.6. Can it set `speed: "fast"` for all of them on Claude Models on Google Cloud (Anthropic managed)?**

Not across the board; fast mode has to be decided per model on this Anthropic-operated platform.

- Claude Fable 5.2 and Claude Mythos 5.2 have fast mode in Messages API requests.
- Claude Opus 5 lacks it here. Its fast mode exists only on the Claude API, in Messages and in Managed Agents.
- Claude Opus 4.6 returns a 400 when a request carries `speed: "fast"`.

Claude Opus 5.5 also has fast mode here. For any other model you add to the router, fast mode on this platform is unconfirmed, so test it before enabling the field.